**I'm scripting a dashboard around `claude agents --json`. Can I find out why a Claude Code session is stuck waiting?**

Read the `waitingFor` field. Claude Code 2.1.162, released June 3, 2026, added it to the output of this command:

```
claude agents --json
```

For a session that is waiting, `waitingFor` shows what the session is blocked on, with a permission prompt being one example. Your dashboard can display that value so people know the cause of the wait and not only that the session has paused. The field first appeared in 2.1.162, so a script that depends on it needs that version or a later one.